Two obstacles can show up in the GitHub table on the Git providers page of Claude's Organization settings while you link GitHub for Claude Tag. If an installation of the Claude GitHub App has a request awaiting approval, its status is **Needs permissions**, and you approve it on github.com by way of **Review permissions**. If an account can't be linked yet, for example because you don't own that GitHub organization, **Link** is disabled and its tooltip explains why.